On the morning of a big estate sale, staff at an auction house are mid-conversation with Claude in Slack when a developer grants it the lot catalog tools. He starts drafting an extra step that would post "your access has changed" so that Claude hears about it.

Claude Tag sends that notice itself. The catalog tools are a Bundle, a named set of access that is attached to a Slack channel or workspace. After an attach request, Claude Tag tells the sessions already running in that place that their access changed, and it does so for channel attachments and workspace attachments alike.

Editing a Bundle's instructions behaves differently: only sessions that start after the update get the new text. Both operations go through the Claude Tag API, which is in beta, needs the `write:claude_tag` scope for changes, and is available to Claude Enterprise organizations only.